Dormant is the status of a Model Context Protocol (MCP) Specification Enhancement Proposal (SEP) that has no sponsor and is closed after 6 months. SEPs are the primary mechanism for proposing major changes to MCP. Sponsorship sets Dormant apart from Draft: a Draft SEP has a sponsor and is under informal review, while a Dormant SEP lacks one and has been closed.